Five commands made up the original file-editing interface of Claude's text editor tool: `view`, `create`, `str_replace`, `insert` and `undo_edit`. Together they covered viewing files, creating them and editing them. They shipped on October 22, 2024, in the tool's initial release, which accompanied Claude Sonnet 3.5. That model is now retired. The version identifier for this initial release is `text_editor_20241022`.